A Python app on Azure Functions, App Service or Container Apps can send a message to `claude-opus-5-6` on the strength of its managed identity. It needs a function returning the Microsoft Entra token string, plus IDs for the federation rule, organization, service account and workspace, read here from environment variables. `<APP_ID>` is the audience app registration's client ID.

```python
import os

import anthropic
import requests
from anthropic import WorkloadIdentityCredentials


def fetch_entra_token() -> str:
    response = requests.get(
        os.environ["IDENTITY_ENDPOINT"],
        headers={"X-IDENTITY-HEADER": os.environ["IDENTITY_HEADER"]},
        params={"api-version": "2019-08-01", "resource": "api://<APP_ID>"},
        timeout=5,
    )
    response.raise_for_status()
    return response.json()["access_token"]


client = anthropic.Anthropic(
    credentials=WorkloadIdentityCredentials(
        identity_token_provider=fetch_entra_token,
        federation_rule_id=os.environ["ANTHROPIC_FEDERATION_RULE_ID"],
        organization_id=os.environ["ANTHROPIC_ORGANIZATION_ID"],
        service_account_id=os.environ["ANTHROPIC_SERVICE_ACCOUNT_ID"],
        workspace_id=os.environ.get("ANTHROPIC_WORKSPACE_ID"),
    ),
)

message = client.messages.create(
    model="claude-opus-5-6",
    max_tokens=1024,
    messages=[{"role": "user", "content": "Say hello to the team"}],
)
print(next(block.text for block in message.content if block.type == "text"))
```

The Anthropic Python SDK class that bundles those inputs is `WorkloadIdentityCredentials`.